Roughly 20 judges serve every million people in India, while developed countries have 150–200 per million. More than 50 million cases are pending, an average case runs past 12 years, and people still awaiting trial account for 76% of those in Indian prisons. At the present rate, the backlog could take centuries to clear. These figures come from Anthropic's customer case study on Adalat AI, the legal-tech nonprofit that builds technology for Indian courts.